**Which turn gets the new level in a four-message history?**

A history holds a user question, Claude's answer, a `system` entry with empty `content` and an `output_config.effort` value, and a second user question. The second question is where the new level applies. The `system` entry comes after an `assistant` turn, and from that position the change starts with the next `user` turn containing new input. The rule belongs to per-message effort, a beta of the Claude API for select models, enabled by the `mid-conversation-output-config-2026-07-01` header.